**Moving from Google Cloud to Microsoft Foundry: do we lose structured outputs?**
*Part of the team is on Bedrock too.*

No. Structured outputs, the feature that constrains Claude's responses to a JSON Schema, have stable status on all of those. Microsoft Foundry supports it as stable, and so does Claude Models on Google Cloud in both forms, Anthropic managed and Google managed. On the AWS side it is stable on Amazon Bedrock, on Amazon Bedrock (bedrock-runtime) and on Claude Platform on AWS. The Claude API completes the set of seven.

If the move also changes your model, note that some schema rules and limits differ on Claude 5.5 and earlier models.